**Q: This morning Claude Desktop shows a banner about my saved key, I can't start anything, and my connectors have vanished from the list. Did my configuration get wiped?**

Your saved file is untouched. When Claude Desktop on third-party (3P) can't decrypt the saved API key that its connection uses, it shows the banner **Claude can’t read your saved key** and doesn't start sessions. Connectors that are set in the same saved configuration aren't listed or started until the app can decrypt the key, which explains the empty list. The app leaves the saved file as it is.

The fix depends on the cause. If the operating system's secure storage wasn't available at launch, restart the app once it is. If the data moved without its secure storage, enter the key again in the in-app configuration window and restart.